**What validation is allowed on a single-question agent's reply?**

The dividing line is whether a model gets called. For a Claude Managed Agents (beta) agent handling questions one by one, a second model call or a second session that grades the reply multiplies cost and should be avoided. Plain string matching in the application, for example searching a manual for each passage the agent quoted, involves no model and is fine. When it finds a mismatch, the application may send the reply back to the session that wrote it, limited to a few attempts. This approach is a code-only check.